Datadog, Sentry and PagerDuty are the three services in the Monitoring category of Claude Tag's connection guides. Each has its own guide, titled Connect Datadog, Connect Sentry and Connect PagerDuty. A guide explains how an admin creates the credential under a dedicated account for Claude, what to paste into the connect form, and which **Allowed websites** value (the URL to allow) to use. The connected account should never be a personal login.